**The `input_schema` of `create_calendar_event` (Claude API example tool)**

`create_calendar_event` is the example tool in Anthropic's agent tutorial. Its `input_schema` requires `title`, `start` and `end`, with the last two being `date-time` strings. `attendees` is an optional array of `email` strings. `recurrence` is an optional nested object holding `frequency` (`daily`, `weekly` or `monthly`) and `count` (an integer, minimum 1).

```python
"input_schema": {
    "type": "object",
    "properties": {
        "title": {"type": "string"},
        "start": {"type": "string", "format": "date-time"},
        "end": {"type": "string", "format": "date-time"},
        "attendees": {"type": "array", "items": {"type": "string", "format": "email"}},
        "recurrence": {
            "type": "object",
            "properties": {
                "frequency": {"enum": ["daily", "weekly", "monthly"]},
                "count": {"type": "integer", "minimum": 1},
            },
        },
    },
    "required": ["title", "start", "end"],
}
```